Amara is prototyping a research assistant whose conversations grow very long and which relies on tools from an MCP (Model Context Protocol) server. She trims old turns with a homemade script, and she copies the server's tool list into a notes file so that she knows which set she tested against.

Two releases of the Anthropic CLI (`ant`) brought beta features relevant to both habits. Version 1.33.0, released on 2026-09-15, added the `compaction` parameter with signed compaction blocks, as a beta. Version 1.35.0, released on 2026-09-22, added support for inline tool definitions and MCP tool-list pinning, in a release entry marked beta. The `compaction` parameter is the one to evaluate against her trimming script, and tool-list pinning against her notes file. Version 1.35.0 or later has all of them, and she should treat them as beta.